An operations engineer maintains several Python MCP servers for a manufacturing plant and reuses tool code among them. He wants a tool to know which server it is running in, and to pull in data the server already exposes. Anthropic's mcp-builder Python guide (anthropics/skills repository) says both are available through `Context`, the object FastMCP injects into a tool whose signature has a `ctx: Context` parameter. Server configuration is reached through `ctx.fastmcp.name`, which gives the server name:

```python
# Access server configuration
server_name = ctx.fastmcp.name
```

For the second need, the guide lists `ctx.read_resource(uri)`, which reads MCP resources. Resources are data exposed through URI templates and registered with a decorator such as `@mcp.resource("file://documents/{name}")`. The guide recommends them for data access with simple parameters.